**From the API span outward: a nested Claude trace in Ruby**

Start at the innermost span of a connected Claude API trace and move outward. The API span comes first. Around it is the SDK span for the Anthropic Ruby SDK call. Around that is a span the application opened and named itself, such as `summarize_issues`. This three-deep OpenTelemetry nesting comes from making the SDK call within a block passed to `tracer.in_span`.

```ruby
tracer.in_span("summarize_issues") do
  # ... send the session event ...
end
```